**Demo projects usually ship without tests, so I assume the email-agent demo in anthropics/claude-agent-sdk-demos launched untested. Correct?**

No, it had tests from its initial release. Version 1.0.0 of the email-agent demo, dated 2025-08-01, included a test suite built with Jest, a testing framework. Three pieces were listed for testing in that release:

- Unit tests for the functionality of `EmailSearcher`, the class in the demo's TypeScript implementation
- Test coverage reporting
- A continuous integration setup

The Jest testing framework setup was also counted as part of the 1.0.0 build system, alongside the TypeScript configuration and the npm package configuration.